**Q: Honestly, I'm busy and I'd rather jump straight into intaking matters. What do I actually gain from sitting through the setup interview in Anthropic's litigation-legal plugin?**

You gain a practice frame that is captured once and reused everywhere. The `cold-start-interview` skill in the litigation-legal plugin (anthropics/claude-for-legal) writes a practice profile, a CLAUDE.md file, and every matter intake, chronology build, brief draft and status rollup in the plugin reads from that file.

The skill states the cost of skipping it plainly: when the frame isn't captured, the plugin makes weaker triage calls, and you have to think from scratch each time. In its own words, "This interview fills the frame once so everything downstream gets sharper."